**Getting Claude to follow team conventions in a connected tool**

Suppose a team has connected its issue tracker to Claude and has its own habits there: new issues belong in a particular project, carry certain labels, and follow a set template. Those habits can be written down as instructions so that Claude uses the tool the way the team does. The place to write them is a custom skill, whose `SKILL.md` instructions Claude loads when a request matches the skill's description. Access to the tracker's data still comes from the MCP connector, not from the skill.